**Q: I believe the Schwab Advisor Services connector for Claude has list tools for accounts, balances, positions and alerts. Is that correct, and what else can it list?**

That is correct. For accounts and the people tied to them, the Schwab Advisor Services connector has `schwab-as-list-accounts`, `schwab-as-list-master-accounts`, `schwab-as-list-account-owners` and `schwab-as-list-profiles`. Balances and positions are covered by `schwab-as-list-balances` and `schwab-as-list-positions`, and there is also `schwab-as-list-rgl-transactions`. Alerts have two tools, `schwab-as-list-alerts` and `schwab-as-list-alert-details`, and client inquiries have `schwab-as-list-client-inquiries`. Those ten are not the whole group, since four further list tools deal with preferences and authorizations. The connector's access to Schwab Advisor Center information is read-only.